`/write-query`, the SQL-writing skill in Anthropic's Data Analyst plugin, opens with a step called "Understand the Request". It tells Claude to parse the user's description for six things. These are the output columns the result should include; filters such as time ranges, segments and statuses; aggregations such as GROUP BY operations, counts, sums and averages; joins across multiple tables; the ordering of results; and limits, meaning a top-N or sample requirement.